A release manager is reviewing a Linux app that embeds Zoom meetings. She wants to know what the code should do when a call ends or a screen closes, and what to verify on Zoom's side before pushing the next version.

The "Confirm Cleanup + Upgrade Posture" step of the Zoom plugin's Meeting SDK Linux preflight runbook, kept in Anthropic's `knowledge-work-plugins` GitHub repository, covers both questions.

For cleanup, the app should leave the meeting and release the Meeting SDK's resources cleanly. It should also remove listeners and subscriptions, the hooks that receive SDK events, during component or app teardown. The same runbook lists listeners attached multiple times or detached too early as causes of random event behavior.

For upgrades, the runbook says to re-check Zoom's quarterly version enforcement windows before release updates, so that check belongs on her list ahead of each update.